A genealogy research agent runs long sessions, and its developer is about to copy history-management thresholds that were tuned for a much shorter job. Anthropic did not reuse them in its Claude Sonnet 5 triage measurement of August 19, 2026. On the long variant, compaction triggered at 80,000 input tokens, up from 50,000 on the 20-issue job. Context editing cleared at least 40,000 tokens once the prompt passed 50,000, up from 2,000 and 20,000, still keeping the three most recent tool uses.

The share of prompt tokens read from the prompt cache is worth watching too. Over the long runs it was 95% with no lever, and 85% with either context editing or the prune, a step that rewrites oversized search results. With the prune, the share was 89% on the first request after a task boundary and 81% on the other requests.